**Q: I'm building a Windows app with the Zoom Meeting SDK that records shared screens. How do I make capture start and stop by itself when people share?**

The screen share capture example in the partner-built Zoom plugin for Claude (in the anthropics/knowledge-work-plugins repository) does this in a function called `onInMeeting(IMeetingService*)`. It first calls `initializeShareCapture()`, which fetches the share and recording controllers and creates the renderer delegate. Then it creates a `MeetingShareCtrlEventListener`, the example's own listener class, with two callbacks: the started callback calls `startShareCapture()` and the stopped callback calls `stopShareCapture()`. Finally it registers the listener with `SetEvent()` on the `IMeetingShareController`, held in `g_shareController`.

```cpp
void onInMeeting(IMeetingService* meetingService) {
    initializeShareCapture(meetingService);

    g_shareEventListener = new MeetingShareCtrlEventListener(
        [](unsigned int userId) { startShareCapture(); },
        []() { stopShareCapture(); }
    );

    g_shareController->SetEvent(g_shareEventListener);
}
```